The deploy pipeline for a library's overdue-notice writer needs a credential tied to an automated account. Its developer can already create personal keys in the project's Claude Platform workspace, so he asks for a higher role in that workspace, expecting it to unlock the key he wants.

He is asking about the wrong role. Claude Platform members have an organization role, and they can also hold a role in each workspace. The organization role determines whether a member can create three kinds of key:

- a service account key
- a key for the default workspace
- a key scoped to the organization

Workspace Limited Developer, Workspace Developer and Workspace Admin cover personal keys and legacy workspace keys in their workspace, with the Claude Code workspace as an exception. For the pipeline's service account key, his organization role is the thing to check.